**Decision guide: compute now, or ask first?**

Anthropic's claude-for-legal repository includes wage-hour-qa, a skill in the employment-legal plugin. For a back-pay calculation it names four inputs and tells Claude to ask before computing if any one is missing. The skill ranks a confident wrong number as the worst output it can produce.

**Is the bonus breakdown known?** If it is missing, Claude is to ask for it. The breakdown matters because discretionary bonuses are excluded from the regular rate, the figure on which FLSA overtime is computed, and the skill treats that category as narrow. A bonus is truly discretionary under 29 U.S.C. §207(e)(3) only when both the fact of payment and the amount lie within the employer's sole discretion, determined at or near the end of the period.

**Was straight time paid for the overtime (OT) hours?** This "pay posture" picks the multiplier, and the skill cites 29 C.F.R. §778.110(b).
- If straight time was paid for every hour, including overtime hours, but no premium was paid, the employee is owed half-time: `unpaid OT = 0.5 × regular rate × OT hours`.
- If the overtime hours were not paid at all, the amount owed is 1.5 × the regular rate on those hours.

Claude is told to declare which posture it assumes before any arithmetic, as the skill identifies this as the computation's most common error.

**Is the willfulness posture established?** The skill puts the limitations period in 29 U.S.C. §255(a) at 2 years, or 3 when the violation is willful. Willfulness is one of the inputs to ask about, and unless the user has settled it, the calculation shows both bookends. The lookback is stated explicitly in either case.

**Which state applies?** Without a state jurisdiction, Claude is again told to ask before producing a figure.